**Can I count on `claude_chat_id` being in every Compliance API activity? The first sample I fetched had it.**

No, that field is specific to chat events. Every Activity object in the feed's `data` array has six top-level fields: `id`, `created_at` (an RFC 3339 string), `organization_id`, `organization_uuid`, `actor`, and `type`, with a value such as `claude_chat_created`. The rest depends on the type: chat events add `claude_chat_id`, and file events add `claude_file_id`.

The two organization fields have the same scoping, one expressed as a UUID. Both can be `null` for events not tied to an organization, such as activities that belong to a member's account. On a copy, which the feed records for a linked organization when certain parent-level activities apply to it, they name the organization it was copied to.